Four situations call for an encryption key on a PostgreSQL-backed, self-hosted Claude Managed Agents server no matter what else is configured: running on Docker Compose, setting `git.allowed_hostnames`, storing OAuth credentials with no secret manager, and using a database that ever had a key. Outside those cases the server can run keyless, at the cost of keeping credentials in the database as plain text. It starts that way only after an explicit opt-in, which is changing `store.allow_unencrypted_credentials` from its default `false` to `true`.